**Scope of a `failed` result (async tools, Claude API)**

A `failed` `tool_result` does one thing for an async tool call: it lets Claude know that the call is over. It is information in the conversation and has no effect on the work that the call started. A test suite, an export or a child process carries on after the result is written. The application that launched the work remains responsible for stopping it and needs its own cancellation code for that.